A real-estate startup has an old Python httpx script that drafts listing descriptions through the Claude API, authenticating with an API key in `x-api-key`. Its maintainer wants to use his `ant` CLI login and plans to paste the login's token where the key used to be.

That swap puts the credential in the wrong place. An `ant` login issues an OAuth token, and OAuth tokens travel in `Authorization: Bearer`. Converting a raw curl or httpx script therefore means replacing the header itself. In curl, the new line is:

```sh
-H "Authorization: Bearer $(ant auth print-credentials --access-token)"
```

For httpx, he removes `x-api-key` and sends an `Authorization` header whose value is `Bearer`, a space, and the token. The `--access-token` flag matters here: it prints the bare token, while the command without flags prints the whole credentials JSON.